**`server.js` in the Zoom Team Chat chatbot example**

`server.js` is the main server file of the Team Chat chatbot example in the Zoom plugin (anthropics/knowledge-work-plugins). It loads environment variables with dotenv, creates an Express app with JSON and URL-encoded body middleware, serves a status message at `GET /`, mounts the webhook handler at `POST /webhook`, and listens on `process.env.PORT || 4000`.

```javascript
require('dotenv').config();
const express = require('express');
const { handleWebhook } = require('./routes/webhook');

const app = express();
const PORT = process.env.PORT || 4000;

app.use(express.json());
app.use(express.urlencoded({ extended: true }));

app.get('/', (req, res) => {
  res.json({ message: 'Zoom Team Chat Bot is running!' });
});

app.post('/webhook', handleWebhook);
```